# How to continue a conversation after a `wait` call in the Claude Messages API

The Claude Messages API creates messages through **POST** `/v1/messages`. Its wait tool, `WaitTool20261101`, is the tool that the model calls when it has nothing to do until a running tool call has a result. The API itself does not wait, so the timing of the next request is your job.

1. **Declare the tool early.** Include it from the first request of the conversation so that `tools` does not change midway. A request must declare it once `messages` holds a `tool_result` whose `status` is `running`, or a later result for the same call.
2. **Choose the moment to resume.** After a `wait` call, send your next request when a result is ready. Also send it when a time limit has passed, whether that is any `timeout_seconds` in the `wait` call's input or your own `max_wait_seconds`.
3. **Answer the `wait` call.** It needs a `tool_result` of its own in that request.
4. **Deliver the finished work.** Send each ready result as a `tool_result` with the `tool_use_id` of the call that it belongs to.

Two other types concern what you send. A message parameter, `MessageParam`, takes one of three forms: `UserMessageParam`, `AssistantMessageParam` or `SystemMessageParam`. If you want to reuse a container across requests, `MessageCreateParamsContainer` is the container identifier for that purpose, and you can supply it as either a `ContainerParams` object or a string.